A language-learning app routes lessons to several Claude models and reuses a long grammar guide through prompt caching. Its forecast applies one discount to all cached tokens and never matches the invoice, because the price of a cache read, as a share of base input price, depends on the model.

| Cache read share | Models |
| :-- | :-- |
| 2.5% | Claude Fable 5.2, Claude Mythos 5.2, Claude Fable 5.1, Claude Mythos 5.1 |
| 5% | Claude Opus 5.6, Claude Opus 5.5, Claude Sonnet 5.6, Claude Sonnet 5.5 |
| 10% | Other models, such as Claude Opus 4.5 |

The forecast needs a per-model rate. One million cached tokens read on Claude Fable 5.2 ($8 base input) cost $0.20. On Claude Opus 5.6 ($4) they also cost $0.20, on Claude Sonnet 5.6 ($2) $0.10, and on the deprecated Claude Opus 4.5 ($5) $0.50.